A platform engineer at a company with an in-house legal team has a worry. The lawyers use legal agents on their own machines, and she has been asked to run the same agents unattended behind the company's workflow engine. She does not want two copies of each prompt drifting apart.

Anthropic's GitHub repository anthropics/claude-for-legal avoids this by shipping every agent two ways. One is a Claude Code plugin, found in the vertical directories at the repo root. The other is a Claude Managed Agent template that a platform team deploys behind its own workflow engine. Each directory under `managed-agent-cookbooks` is a deploy manifest that references the canonical system prompt and skills from the matching plugin, so there is one source of truth. The repository puts it as "Same agent, same skills — pick your surface." She deploys from the manifests, and the prompts stay in the plugins.